Claude Managed Agents divides the work of running an agent between the user and Anthropic. Users define the task, the tools and the guardrails. Anthropic runs the agent on its infrastructure and handles the agentic loop underneath. That includes how to give an agent an execution environment to call tools, how to recover when something fails, multi-agent orchestration, and more.